`Can't open — this session is running in another terminal` is the refusal that Claude Code v2.1.248 introduced in agent view, the research-preview screen for background sessions started with `claude agents`. It appeared on opening a stopped row whose conversation had been resumed in a different terminal. Such a row displayed `Open in a terminal` instead of being grouped under `Working`. Before that release, opening the row launched a second process that wrote to the same conversation.